**Code review: keeping the server-side fallback beta across a conversation**

The change under review belongs to a chat service on the Claude API. It uses server-side fallback, the beta feature that retries a refused request on another model through the `fallbacks` parameter. The service sends the header value `server-side-fallback-2026-07-01` for normal user turns, but a new "summarize this chat" path replays the stored history with no beta at all.

**Comment 1: the summary path can fail.** When a model refuses and another takes over, the response contains a `fallback` block. This service saves those blocks in its history. Replaying such a history without a `server-side-fallback` beta yields a 400 `invalid_request_error`:

```text
messages.{i}.content.{j}: Input tag 'fallback' found using 'type' does not match any of the expected tags: {tags}
```

The wording doesn't mention a header, yet the missing beta is the cause. Please attach `server-side-fallback-2026-07-01` to every request of the conversation, the summary call included.

**Comment 2: the logs can't explain a fallback.** Only the final text is recorded today. Store `usage.iterations`, which lists the models that ran in the order they ran, along with the `fallback` blocks, which state the category of each refusal.

**Comment 3: keep what support needs.** If we have to ask support about a fallback problem, we should send the request ID and the response's `stop_details`. Neither is logged yet, so please add both.